**Q: Can Claude take a closer look at part of the screen before it clicks? The app I'm automating is packed with controls.**

Yes. Claude 4.6 and 4.7 models support a zoom capability in computer use, which lets the model inspect specific screen regions at higher resolution before clicking. Anthropic's May 13, 2026 guide "Best practices for computer and browser use with Claude" recommends zoom for dense UIs like yours. You turn it on with `enable_zoom` in the tool configuration:

```python
{
    "type": "computer_20251124",
    "name": "computer",
    "display_width_px": 1280,
    "display_height_px": 720,
    "enable_zoom": True
}
```

The guide lists zoom among the strategies to consider when an application frequently involves clicking small targets.